Say an app wants to treat a sign-in from a minute ago differently from an older one. In the beta feature for signing in with Claude, request parameters can't produce a new sign-in on demand: a person isn't made to sign in to Claude again by `max_age`, nor by `prompt=login`. The app can instead find out when the last sign-in took place and base its decision on that. This information is in the claim called `auth_time`.